What did the agent pass to that tool, what came back, and how many tokens were used? Those answers, together with status events, can be shown in the terminal while following a Claude Managed Agents session with `ant beta:sessions connect` from the `ant` CLI. A user who is already attached presses Ctrl+O to toggle them. A user who wants them from the first screen starts the command with `-v` or its long form, `--verbose`.